**From a claimed session ID to the session's file references**

Once the `ant` CLI has claimed work with `ant beta:worker poll --on-work`, your handler or spawn script holds a session ID but no metadata. To find out which files that self-hosted Claude Managed Agents session needs, it must ask the API for the session itself and read the `metadata` field. The request for this in the Managed Agents beta is `GET /v1/sessions/{session_id}`, with the work item's session ID in the path.